**A labeled ratio where a share would be**

One line under a result in a Claude API latency report may show a change's own measured ratio, with a label saying so, instead of a share from a removal test. The search finished before that change was taken out, and no further money is spent just to fill the gap. The line sits in the hand-over of a measured latency search, which compares the baseline, both results and their ties on seconds at the chosen percentile, any second wait, quality, cost per task and full passes run.